**I thought using self-hosted sandboxes meant our Claude Managed Agents transcripts stay with us. A colleague says that's a different thing from self-hosted Managed Agents. Who's right?**

Your colleague is. With self-hosted sandboxes you host only the sandboxes, and Anthropic runs the rest. Whenever Anthropic runs Claude Managed Agents, this setup included, it stores session transcripts until you delete them. Legacy zero data retention (Legacy ZDR) doesn't cover those transcripts.

Self-hosted Claude Managed Agents is the arrangement in which you run the server, its database, and the sandboxes. There you store each transcript, meaning the session's history, yourself. The conversation still reaches your inference provider, the service answering model calls, because those calls carry it.